**Q: I've taught science for years, and my exit tickets usually have three or four quick recall questions. I assume the science lessons from Anthropic's `k12-lesson-plan-creation` skill end the same way?**

No. The science guidance for that skill, in the anthropics/k12-teacher-skills repository, calls for one item, and it asks for application. Students must apply that day's Disciplinary Core Idea (DCI), which is the content idea of the lesson. They do so using a Science and Engineering Practice (SEP) and the lesson's Crosscutting Concept (CCC). These are the same three dimensions that the lesson plan states separately as its three-dimensional learning targets, so the single closing item draws on all of them together.